**Haiku 3, Haiku 3.5... I keep mixing them up, sorry! What happened to each one in February 2026?**

Both changed status on February 19, 2026, but in different ways. Claude Haiku 3.5 (`claude-3-5-haiku-20241022`) was retired that day: requests to it on the Claude API returned an error, although it remained available on Amazon Bedrock and Google Cloud. Claude Haiku 3 (`claude-3-haiku-20240307`) was only deprecated, meaning its end was announced, with retirement scheduled for April 20, 2026. That retirement took place on April 20, after which all requests to Claude Haiku 3 returned an error. So the higher-numbered model left the Claude API first. Anthropic recommended the same replacement for both: Claude Haiku 4.5.